The Android Video SDK and iOS Video SDK are described as native mobile custom UI by the Zoom plugin's `build-zoom-video-sdk-app` skill, published in anthropics/knowledge-work-plugins. Beyond that shared description, the skill notes tokenized sessions for Android and a delegate-driven lifecycle for iOS. Their guides are `android/SKILL.md` and `ios/SKILL.md`, both part of the skill's coverage of Zoom Video SDK for custom video sessions.